**Which comes first: adding the CA or renewing the server certificate?**

Adding comes first. On a Claude Enterprise MCP tunnel with a server certificate that you supplied, you and an Owner add the new certificate authority (CA) to the tunnel before any install gets a certificate from it. Renewal follows and covers all installs, and the file used to check the renewed certificate is the new CA's `ca.crt`, not the old one. The two steps are titled "Add the new CA to the tunnel" and "Deploy a certificate from the new CA".